**The `passthrough` profile type and who sends it (Linked billing on Claude Platform, beta)**

`passthrough` is one of two user profile types, the other being `application`. Organizations that resell API access choose it when they create a customer's profile for Linked billing (beta), by adding this field to the creation request:

```json
"access_type": "passthrough"
```

A creation request with no `access_type` produces an `application` profile, so a reseller has to send the field explicitly.